An import error that appears well after an apparently clean install can result from mixing two kinds of Python tooling. Commands like `pip` and `conda install` change whichever environment is currently active, whereas `uv`, `poetry`, `hatch` and `conda` look after an environment of their own, so combining them can put a package somewhere unintended without any warning. A successful import in one environment says nothing about a different one. The rule that follows, to use one path for installing, running and verifying, is stated in `rightmodel/TAU_BENCH_SETUP.md`, Anthropic's τ-bench setup guide for the Picking the Right Model workshop.